**Q: One teammate seems stuck with Claude Code, and I keep answering the same questions from everyone else. Which Champion Kit commands help with people rather than events?**

Look at the two commands the Champion Kit plugin for Claude Code lists under "Bring people along."

For the stuck teammate, use `/champion-kit:climb`. It works out which step someone is on and what to try next, and it can do this for a teammate, for you, or for your team. The kit has its own steps of AI adoption, which aren't part of the Claude Code docs.

For the recurring questions, use `/champion-kit:faq`. It turns repeat questions into an answer the team can find.